During setup, an IP specialist at a toy company admitted that deadlines for renewing registrations keep catching her by surprise. The cold-start-interview skill of the ip-legal plugin, in Anthropic's claude-for-legal repository, uses that complaint once the practice profile is written. Claude first shows a summary rather than the whole file and asks what it got wrong.

It then proposes starter skills based on what the user said hurts. For renewals that sneak up, it offers the portfolio tracker and asks, "Want to pull everything due in the next 90 days?" Had she said enforcement is slow, it would offer the cease-and-desist skill wired for her approval chain. Had she said open source is a mess, it would offer the OSS compliance skill to scan a repo and flag obligations. Claude also offers a test run: a clearance check on a proposed mark.